`ClaudeSDKClient` runs a Claude Agent SDK agent in Python as an async context manager. In the Claude Cookbook tutorial "The chief of staff agent" (September 12, 2025), the client receives a `ClaudeAgentOptions` object with `model`, `cwd` and `setting_sources`. The prompt goes out through `agent.query`, and `agent.receive_response()` yields each message for processing and collection.

```python
from claude_agent_sdk import ClaudeAgentOptions, ClaudeSDKClient

MODEL = "claude-opus-5-5"
messages = []
async with ClaudeSDKClient(
    options=ClaudeAgentOptions(
        model=MODEL,
        cwd="chief_of_staff_agent",
        setting_sources=["project"],
    )
) as agent:
    await agent.query("What's our current runway?")
    async for msg in agent.receive_response():
        messages.append(msg)
```